Where on disk should agent-made files go? A meal-kit company's developer faces that question while building a worker that collects shopping lists from many agent runs, and has started writing a function that strips odd characters from each file's name.

For Claude Managed Agents downloads in Python, the name can stay out of the path entirely. Each session gets a folder named after `session.id` under `session_files`, and each file is saved under its `f.id`. `f.filename` is untrusted: printing it for a person to read is fine, but it must not become a path.

```python
import os

out_dir = os.path.join("session_files", session.id)
os.makedirs(out_dir, exist_ok=True)

for f in files.data:
    if not f.downloadable:
        continue
    out_path = os.path.join(out_dir, f.id)
    client.beta.files.download(f.id).write_to_file(out_path)
    print(f"Saved {f.filename} to {out_path}")
```

`files` is the result of `client.beta.files.list(scope_id=session.id, betas=["managed-agents-2026-04-01"])`.